An engineering manager notices that her teams spend more of every quarter on upgrades and less on features, although headcount has barely moved. She wants to know how a larger company responded to that squeeze.

Niklas Gustavsson of Spotify described it in his Office Hours interview with Boris Cherny. He said that 5 or 6 years before the conversation, Spotify identified that its code base was growing about seven times faster than the number of engineers supporting it. For a company with endless ideas to ship, being bogged down by maintenance "was not a good place to be." Spotify began trying to automate as much maintenance as possible. Much of it was dull work: migrating to the latest Java version, library updates, and moving from one API to another across all the code.